**Weighing evidence in user research synthesis**

Research synthesis is the work of turning interview notes, survey responses and support tickets into a small set of structured findings. Anthropic's product-management plugin, published in the GitHub repository anthropics/knowledge-work-plugins, includes a skill called synthesize-research that guides Claude through this work, and several of its tips concern how evidence should be weighed.

The first principle is about where findings come from. The skill instructs Claude to "Let the data speak" and not to force findings into a narrative decided in advance. A team may begin a study expecting a particular story, but the findings should follow from what participants actually reported and did.

A second principle ranks kinds of evidence. Stated preferences are what users say they want or do; behavioral data records what they actually did. The skill asks Claude to keep the two apart and treats behavioral data as the stronger of the two.

The third concerns certainty. Claude is told to state openly how confident it is in each finding. The skill's own yardstick is that "A finding from 2 interviews is a hypothesis, not a conclusion."

Finally, the skill addresses data that disagrees with itself. It regards contradictions as interesting rather than inconvenient, on the grounds that they often reveal distinct user segments, meaning groups of users who differ from one another. This fits with the first principle: a conflict that would spoil a predetermined story may be a sign that more than one kind of user is present in the data.